**Comparing /build-website and /launch-website in the SearchAtlas Toolkit**

Two commands in the SearchAtlas Toolkit deal with new websites, and their names are easy to confuse. The toolkit is a Claude marketplace plugin, presented in its listing as the official SearchAtlas command-line toolkit. Its SEO, Google Business Profile (GBP), PPC, content and AI visibility workflows are powered by the SearchAtlas MCP. SEO means search engine optimization, PPC means pay-per-click advertising, and MCP is the Model Context Protocol.

| | `/build-website` | `/launch-website` |
|---|---|---|
| Main action | Generates a brand new marketing website | Plans a complete new-site launch |
| Data it draws on | Brand vault data | Live SearchAtlas MCP data |
| What it covers | Brand intake, market research, design selection, content generation | Site architecture, per-page SEO briefs, tracking setup |

With `/build-website`, the result is a site. The command works through SearchAtlas Website Studio and starts from a brand vault, which holds a brand's data in SearchAtlas. The process is guided end-to-end, beginning with brand intake and continuing through market research, design selection and content generation.

With `/launch-website`, the result is a plan. It lays out the site architecture, writes an SEO brief for each page and covers tracking setup. The per-page briefs include keywords, metadata, schemas and FAQs.

A user who wants a marketing website generated from brand data is looking for `/build-website`. Someone who needs the architecture, briefs and tracking of a new site planned out is looking for `/launch-website`.